Dana manages seven backend engineers, and at the end of every quarter she opens a blank document per person and tries to recall what each one did three months ago. Her reviews end up leaning on whatever happened in the last two weeks.

Claude Cowork fits this job. It can draft performance reviews for an engineering manager's reports, producing one review draft per person. Each draft is grounded in the report's work, has evidence linked to its claims, and is written against the manager's own career framework. Dana puts her framework, review template, last cycle's reviews and team roster in one folder, points Cowork at it, connects tools such as GitHub and Slack, and asks for the reviews with evidence linked for every claim and no rating. Cowork writes each engineer's draft back to that folder.